# Standard and Premium seats compared: Claude Team plan for scientists

Anthropic's Claude Team plan for scientists has two seat types. The lower prices below are promotional, are not guaranteed because availability is limited, and are confirmed after verification at sign-up.

| | Standard seat | Premium seat |
|---|---|---|
| Promotional price | $0 per month | $15 per month |
| Regular price | $20 per month | $100 per month |
| Annual billing | $0 per seat | $180 per seat |
| Usage | Baseline | 5x more usage (extra usage limits apply) |
| Long-running analyses | Baseline limits | Higher limits |

**What both seats share.** A Premium seat contains everything in a Standard seat, so the following features come with either one:
- access to Claude Science, Claude Code and Cowork
- plugins for scientific databases and skills
- shared projects and file creation
- central billing and administration
- single sign-on (SSO)

**Where they differ.** The two additions in Premium both concern capacity: five times more usage and higher limits for analyses that run a long time. The list of tools is the same for both seat types.

**Group size.** The minimum is 1 seat. A group may hold from 1 to 25 seats, and Anthropic asks larger groups to get in contact.

**Beyond either seat.** A project can outgrow the capacity that the group already has. In that case the group can apply for extra usage credits through Anthropic's AI for Science program, which is a grant program for ambitious research.